Sellers on a secondhand furniture marketplace attach a photo, and Claude writes a description of it. The developer has no idea how much a picture adds to a request and has been penciling in a made-up figure. Claude's token counting endpoint measures the image and the text together. In the Anthropic Python SDK, the user message's `content` is a list of both blocks, and `image_data` is the base64-encoded image as a UTF-8 string:

```python
import base64
import anthropic
import httpx2

image_url = "https://platform.claude.com/docs/images/vision-example.jpg"
image_media_type = "image/jpeg"
image_data = base64.standard_b64encode(httpx2.get(image_url).content).decode("utf-8")

client = anthropic.Anthropic()

response = client.messages.count_tokens(
    model="claude-opus-5-6",
    messages=[
        {
            "role": "user",
            "content": [
                {
                    "type": "image",
                    "source": {
                        "type": "base64",
                        "media_type": image_media_type,
                        "data": image_data,
                    },
                },
                {"type": "text", "text": "Describe this image"},
            ],
        }
    ],
)
print(response.json())
```

For this sample JPEG on `claude-opus-5-6`, the estimated count is `{ "input_tokens": 1028 }`. The image must be base64, since `url` and `file` sources return `invalid_request_error` at this endpoint.